At a regional bank, credit analyst Yusuf spends hours turning financial statements and deal documents into memos that follow the firm's method and approved layout. The documents already sit in Box, and he wonders whether an agent could draft the memo for him to check.

A customer testimonial that Anthropic published about Box Agent describes this case. It says the Skills API on the Claude Platform, which lets developers upload and version folders of instructions, scripts, and templates called skills, "gave us a straightforward way to build specialized document creation into Box Agent." For a bank, a skill captures the firm's credit methodology and approved memo format. Box Agent applies it to the financial statements and deal documents already in Box and produces a source-grounded credit memo for analyst review. The testimonial adds: "Banks get agents for complex workflows without building each one from scratch."